Twenty turns into a conversation, an application may need to give Claude a new system instruction without editing the top-level system prompt or disturbing the cached prefix before that point. Claude Platform handles this with a mid-conversation system message. If the instruction should lapse at the next user message, and then remain in the history while rendering nothing and costing no input tokens, the right variant is a turn-scoped system message.